Two early stops look alike in a home renovation estimator. Claude uses web search for building-material trends and calls the contractor's own `lookup_labor_rate` function, and the developer funnels both stops into one handler that hunts for a function to run. Sometimes it finds none.

The Claude Messages API separates these cases through `stop_reason`. The value `tool_use` appears whenever Claude stops to call a tool that the developer's code runs, such as `lookup_labor_rate`. That situation never produces `pause_turn`.

The value `pause_turn` concerns server tools, which the API runs, such as web search. It means the server-side sampling loop reached its iteration limit, by default 10 iterations for each request.

Each value needs its own branch: run the tool and return its result for `tool_use`, and send the assistant content back for `pause_turn`. Requests that enable Resumable Messages (beta) follow that feature's steps instead.